Context window accounting for thinking with tool use on the Claude API starts out all-inclusive. In the tool request turn and the tool result turn, every input and output component counts toward the window, and every output component is billed as output tokens. The next `user` turn brings a single reduction on models that strip previous thinking blocks (Claude Haiku 4.5, for example): previous thinking tokens no longer count. All other previous blocks still do.